A Claude Code process whose memory keeps climbing until it crashes or gets killed, while a program pipes newline-free data into `claude -p --input-format stream-json`, is showing the behavior of versions older than v2.1.257. Those versions held all of that input in a buffer and applied no cap. Newer versions end the run with exit code 1 and an error on stderr once 268,435,456 characters (`256M` in the message) arrive without a newline. The cap dates from v2.1.257.